Testers of Darnell's project-setup tool behave differently when Claude lists options. One types `2`, another types `1,3`, and a third types "jquery" because nothing listed suits her.

A terminal handler for `AskUserQuestion`, the clarifying-question tool of the Claude Agent SDK, can accept all three replies. This TypeScript helper splits the reply on commas, turns valid numbers into option labels joined with `", "`, and falls back to the raw text when no valid number is found:

```typescript
function parseResponse(response: string, options: any[]): string {
  const indices = response.split(",").map((s) => parseInt(s.trim()) - 1);
  const labels = indices
    .filter((i) => !isNaN(i) && i >= 0 && i < options.length)
    .map((i) => options[i].label);
  return labels.length > 0 ? labels.join(", ") : response;
}
```

So "jquery" reaches Claude as typed. When a question has `multiSelect` set, Darnell prints "(Enter numbers separated by commas, or type your own answer)" so testers know several picks are accepted.